A game studio's developers keep their repositories in several places under their user accounts. Kofi, who writes the device configuration, is tempted to save time with one entry covering each person's whole home directory, since everything lives somewhere beneath it.

That shortcut is one to avoid in Claude Desktop on 3P (third-party). The managed key `allowedWorkspaceFolders` lists the folders that Claude can use, subfolders included, and Claude can read and write in each one unless its `mode` is `ro`. A home folder should not be listed, because it holds SSH keys and shell start-up files.

Kofi names the working folders individually instead of `~` alone:

```json
{
  "allowedWorkspaceFolders": [
    { "path": "~/repos" },
    { "path": "~/assets" }
  ]
}
```

The `~` still expands for each user, so the same two entries work across the studio.